**Q: Does the Claude SDK rewrite or soften my prompt before retrying a refusal on another model? And how many tries does it make?**

There is no rewriting. Client-side fallback, a beta feature of the Claude SDKs, takes the original request that was refused and sends it to the next model in the fallback list you configured. The number of tries is bounded by that list: the SDK moves from one entry to the next, stopping when a model answers or when no entries remain. If the list runs out with every model having declined, your call returns the final refusal as a response, not an error. When you stream, some refusals aren't retried at all, so check the stop reason there.